Losing the advisor model's input partway through a turn is survivable in Claude Managed Agents (beta; advisors not on Amazon Bedrock): whether the consultation failed or was interrupted, the agent is told generically that it failed and continues. That makes it safe to cancel a single consultation, which you do by sending `user.interrupt` with the advisor thread's `session_thread_id`. Interrupting at the session level while a consultation is underway ends the advisor thread without delivering any advice.